**Decision guide: which cloud platform for Resumable Messages with a 5.6 model?**

Resumable Messages (beta) continue one long Claude turn over multiple Messages API requests by means of a resumption token. This guide compares four cloud offerings: Amazon Bedrock, Amazon Bedrock (bedrock-runtime), Claude Platform on AWS, and Microsoft Foundry (hosted on Azure). Start from the model you want.

**You want Claude Opus 5.6.** Of these four, Claude Platform on AWS is the only one that lists it for Resumable Messages.

**You want Claude Sonnet 5.6.** Two choices exist among the four: Claude Platform on AWS and Microsoft Foundry (hosted on Azure). Neither Bedrock offering lists it.

**You also want a Claude Fable model on the same platform as your 5.6 model.** Pick Claude Platform on AWS, whose beta list covers eleven models:

- Claude Fable 5.2, Claude Fable 5.1, Claude Fable 5
- Claude Opus 5.6, Claude Opus 5.5, Claude Opus 5, Claude Opus 4.8
- Claude Sonnet 5.6, Claude Sonnet 5.5, Claude Sonnet 5
- Claude Haiku 5.5

Microsoft Foundry (hosted on Azure) has a shorter beta list of seven, with no Fable model:

- Claude Opus 5.5, Claude Opus 5, Claude Opus 4.8
- Claude Sonnet 5.6, Claude Sonnet 5.5, Claude Sonnet 5
- Claude Haiku 5.5

**You want a Claude Mythos model.** Neither Claude Platform on AWS nor Microsoft Foundry (hosted on Azure) lists one for this feature.

The required beta header for Resumable Messages is `resumption-2026-10-08`:

```http
anthropic-beta: resumption-2026-10-08
```

A beta header is what opens experimental features and new model capabilities ahead of their arrival in the standard API.